**We want our in-meeting Zoom app to highlight whoever is talking and also show when people send reactions. Are there hooks for those?**

Both have an event in the Zoom Apps SDK, as listed in the events reference of the partner-built Zoom plugin for Claude. `onActiveSpeakerChange` fires when the active speaker changes and gives you `participantId` and `screenName`. `onReaction` fires when a participant sends a reaction and gives you `participantId` and `reaction`. The two share `participantId`, but only the speaker event is shown with a `screenName`.

```javascript
zoomSdk.addEventListener('onActiveSpeakerChange', (event) => {
  const { participantId, screenName } = event;
});

zoomSdk.addEventListener('onReaction', (event) => {
  const { participantId, reaction } = event;
});
```

Each event name belongs in the `capabilities` array of `zoomSdk.config()`, and both listeners are registered after that call succeeds.